**Q: Can Claude show me what's due in Trello and help me find time for it?**

The Trello connector on Claude is meant for that. Its listing in the Claude marketplace names this as one of its uses: getting a clear view of what's on your plate and scheduling time to get things done. The example prompt it offers is:

"Show me any Trello cards due this week and book focus time on my calendar to get them done."

That single request has two parts. First, Claude is asked to surface the Trello cards with due dates in the current week. Second, it is asked to book focus time on the calendar so that those cards get finished.